**Design note: a CI job that syncs agent definitions to Claude Managed Agents**

*Context.* Our agent definitions (model, system prompt, tools, MCP servers, skills) live in the repository. After each merge, a CI script sends them to Claude Managed Agents with `agents.update()`, which calls `POST /v1/agents/{id}`. Nobody else is meant to change these agents.

*Decision 1: leave `version` out of the update.* The field is optional. Sending it turns on optimistic concurrency, meaning the API checks that the caller is working from the current version. Leaving it out makes the update apply unconditionally, and that suits a hand-rolled sync loop that owns the agent. The cost is silence: when two updates overlap, the most recent one replaces the other and neither caller receives an error. We accept this only because the script is the single writer.

*Decision 2: push on every merge, even when nothing changed.* A new version, numbered with the next integer in a sequence that begins at 1, appears only when an update alters the agent. An update that changes nothing returns the current version, so repeated runs do not inflate the numbering.

*Decision 3: check in complete lists.* The array fields `tools`, `mcp_servers` and `skills` are replaced wholesale rather than merged. Each definition file therefore holds the full list for any array it sends. A `null` or `[]` in one of those fields clears it on the agent.

*Decision 4: record the result.* Both `agents.create()` and `agents.update()` return `version`. The job stores that number next to `agent_id` so that other services can pin sessions to it. A service that needs the newest number for an existing agent reads `.version` from `GET /v1/agents/{id}`.